# Glossary for the Tunnel OAuth configuration form

**Tunnel OAuth configuration.** A connector setting in Claude Enterprise that holds the OAuth URLs for an MCP server reached through an MCP tunnel. The metadata documents stay as they are.

**Tunnel hostname.** A route's name plus the tunnel domain, such as `https://auth.abc123.tunnel.anthropic.com`. Only Claude can connect to it.

**Issuer.** The `https://` identifier found in the authorization server's metadata and tokens. Claude validates against it and never opens a connection to it, so an internal value like `https://sso.example.corp:8443` is fine.

**Authorization endpoint.** The `https://` sign-in URL, written with the host and port that members' browsers use. It may be public or on the corporate network. An address under `tunnel.anthropic.com` isn't allowed here.

**Token endpoint.** Ordinarily the tunnel hostname of the authorization server's route, followed by the path exactly as the server's metadata gives it: `https://auth.abc123.tunnel.anthropic.com/oauth/token`. One alternative exists, a public `https://` URL that Claude can reach and that shares scheme, host, and port with **Authorization endpoint**. The limit is there because Claude sends the token exchange and the client credentials to the token and registration URLs.

**Registration endpoint.** The same kind of URL as the token endpoint, for example `https://auth.abc123.tunnel.anthropic.com/oauth/register`. Dynamic client registration requires it. It has to stay blank when you bring your own OAuth client, and the Owner supplies that client's ID instead.

**Requested scopes.** A space-separated list of what Claude asks for at sign-in, such as `openid docs:read docs:write offline_access`. Under dynamic client registration, it may contain only scopes that Claude registers.

**`offline_access`.** A scope to include whenever the authorization server's metadata lists it, so that members stay connected.